The tide-table service for a sailing club has run untouched for years. Its maintainer types `cargo add anthropic`, copies in an example that uses `Client::from_env()`, and finds that the installed crate looks nothing like the example. `Cargo.toml` shows a version beginning with 0.0.

That version is a different project. Releases 0.0.x of `anthropic` are a community crate with its own interface, and Anthropic's official Rust SDK (in beta) starts at 0.1.0. Cargo picks 0.0.x when the Rust toolchain is too old or when the project's `rust-version` is set too low. The official SDK needs Rust 1.94.1 or later.

Remove the crate, update whichever of the two is out of date, and add the crate again:

```bash
cargo remove anthropic
# update the toolchain or the project's rust-version
cargo add anthropic
```